**Questions and answers: paired `Param` types in the Claude Messages API**

Several types in the Claude Messages API come in pairs, one with a plain name and one with `Param` in its name. The pairs for citations and code execution show how much the two halves can differ.

*Do `CitationsConfig` and `CitationsConfigParam` match?*
They share one field, a boolean called `enabled`, but declare it differently. `CitationsConfig` gives `enabled` a default of `false`. `CitationsConfigParam` marks `enabled` as optional.

```
CitationsConfig         enabled: boolean (default: false)
CitationsConfigParam    enabled: optional boolean
```

*Do the code execution output blocks have the same fields?*
Yes. `CodeExecutionOutputBlock` and `CodeExecutionOutputBlockParam` both carry `type: "code_execution_output"` together with a string `file_id`.

*How do the code execution result unions line up?*
A union is a type that takes one of several alternative shapes. `CodeExecutionToolResultBlockContent` and `CodeExecutionToolResultBlockParamContent` each offer three alternatives:

| `CodeExecutionToolResultBlockContent` | `CodeExecutionToolResultBlockParamContent` |
|---|---|
| `CodeExecutionToolResultErrorObject` | `CodeExecutionToolResultErrorParam` |
| `CodeExecutionResultBlock` | `CodeExecutionResultBlockParam` |
| `EncryptedCodeExecutionResultBlock` | `EncryptedCodeExecutionResultBlockParam` |

*Can a `Param` name always be formed by appending `Param`?*
No. Appending works for `CitationsConfig`, `CodeExecutionOutputBlock`, `CodeExecutionResultBlock` and `EncryptedCodeExecutionResultBlock`. It fails for `CodeExecutionToolResultErrorObject`, whose counterpart is `CodeExecutionToolResultErrorParam`. It also fails for the union itself, where `Param` sits before `Content` in `CodeExecutionToolResultBlockParamContent`.